# Thinking blocks are bound to their conversation

A client of the Claude API sends earlier turns back in `messages`, and those turns may include thinking blocks. When the history has been edited and is replayed together with such blocks, several models answer with a 400: `Invalid signature in thinking block ... bound to a different conversation`. For Claude Fable 5.2, Claude Mythos 5.2, Claude Opus 5.6 and Claude Sonnet 5.6 this holds on every account. For Claude Fable 5.1, Claude Mythos 5.1, Claude Opus 5.5, Claude Sonnet 5.5 and Claude Haiku 5.5 it holds under preserved thinking.

Prevention means treating the transcript as append-only: new material goes at the end, and old turns stay as they were. Four mechanisms take the place of edits. They are mid-conversation `role: "system"` or tool-change messages, turn-scoped `clear_at` reminders that are never deleted, server-side context editing, and summary-only compaction.

A conversation that has already failed can be repaired once by strip-and-retry. The client removes the thinking block named in the error and all thinking blocks that follow it, keeps the text and tool calls, and resends. The cut is wider when the history contains `role: "system"` messages or two consecutive messages with the same role, because then every thinking block has to go. A second recovery option is `prefix_mismatch_behavior: "drop_block"`, which requires thinking to be on and cannot be used with Claude Sonnet 5.5's `between_tools` setting.

The field `thinking.block_binding` depends on a beta. Without the `thinking-binding-controls-2026-08-01` header, the request fails with a 400, `block_binding: Extra inputs are not permitted`. Where the controls beta is offered, the header resolves it. Anywhere else, `block_binding` is removed and strip-and-retry is the recovery method.